**How to set the token thresholds of `InstantCompactingChatSession`**

`InstantCompactingChatSession` is a Python class from the Claude Cookbook recipe "Session memory compaction". It uses the Anthropic Python SDK to chat with Claude while keeping a session memory, a running summary that replaces the history when the context fills. Its constructor takes a system prompt and three token thresholds:

```python
def __init__(
    self,
    system_message="You are a helpful assistant",
    context_limit: int = 12000,
    min_tokens_to_init: int = 7500,
    min_tokens_between_updates: int = 2000,
):
```

1. Pass your own `system_message`. If you omit it, the session uses "You are a helpful assistant".
2. Set `context_limit`. This is the point at which the conversation is compacted so that it does not exceed model limits. The demo default is 12000.
3. Set `min_tokens_to_init`. When the conversation reaches this many tokens, the first session memory is created. Unlike traditional compaction, which waits for a full context, this happens proactively in the background. The demo default is 7500, well below the default `context_limit`.
4. Set `min_tokens_between_updates`. It is the number of new tokens that must accumulate before the memory is refreshed, and the demo default is 2000. The value has no effect until the initial memory has been created.

A session that spells out the demo's values and changes only the system prompt looks like this:

```python
session = InstantCompactingChatSession(
    system_message="You are a creative writing assistant",
    context_limit=12000,
    min_tokens_to_init=7500,
    min_tokens_between_updates=2000,
)
```

With these numbers, summarizing starts at 7500 tokens, refreshes follow after each further 2000, and the swap happens when the next message would bring the total to 12000.